**Q: Am I right that the company research step in Anthropic's initiating-coverage skill only wants the last few earnings calls, not years of them?**

Yes. Task 1 (Company Research) of the initiating-coverage skill, in the equity-research plugin of the anthropics/financial-services repository on GitHub, asks for earnings transcripts from the last 2-3 quarters. Those transcripts are one of four items that the task gathers from the company's website and its investor relations (IR) pages. The other three are investor presentations, press releases and product documentation. All four are classed as primary sources, meaning material about the company itself, alongside the SEC filings collected when the company is publicly traded.